**30 days instead of 7**

Thirty days is the longest that recurring work can continue in a Claude Code session under release 2.1.330, up from 7 days, and it holds only while that session keeps running. Tasks created before this release keep the old 7-day cutoff. The change covers recurring scheduled tasks and the `/loop` command, and both now state when they end.